Nadia's team at a warehouse-robotics company uses Claude Platform on AWS. She found a sample command for reading one stored note, but it pointed at `api.anthropic.com` and used an Anthropic API key, while she works with AWS credentials.

On Claude Platform on AWS, the beta Retrieve a Memory request goes to a regional host, is signed with SigV4, and names the workspace in a header:

```bash
curl https://aws-external-anthropic.$AWS_REGION.api.aws/v1/memory_stores/$MEMORY_STORE_ID/memories/$MEMORY_ID \
    -H 'anthropic-version: 2026-10-21' \
    -H 'anthropic-beta: agent-memory-2026-07-22' \
    --aws-sigv4 "aws:amz:$AWS_REGION:aws-external-anthropic" \
    --user "$AWS_ACCESS_KEY_ID:$AWS_SECRET_ACCESS_KEY" \
    -H "x-amz-security-token: $AWS_SESSION_TOKEN" \
    -H "anthropic-workspace-id: $ANTHROPIC_AWS_WORKSPACE_ID"
```

The region appears twice, in the hostname and in the `--aws-sigv4` string. Nadia's access key and secret go in `--user`, her session token goes in `x-amz-security-token`, and the workspace ID goes in `anthropic-workspace-id`. The path ends with the memory store's ID and the memory's ID.